A Claude API application running on a Claude 4.6 or later model, Fable and Mythos among them, meets the model condition for having web results filtered by code ahead of the context window. The tool condition is a web search version of `web_search_20260209` or newer, or a web fetch version of `web_fetch_20260209` or newer. When model and tool version both qualify, the request is supported for dynamic filtering.